In the Claude for Manufacturing plugin, the `daily-production-report` skill instructs Claude to compute nothing new when it draws the floor schematic. For each machine whose mapping to a data asset is `confirmed`, the values come from that machine's row in the report's figures block: OEE (overall equipment effectiveness), availability, performance, quality, downtime minutes and the start of any open outage. The drawing itself is inline SVG built in code. Its numbers are baked in, and the canvas proportions are taken from `canvas_aspect`.